**One API call, so one charge?**

*Finance is asking. A Fable 5.2 reply got cut off by a decline partway through and Opus 4.8 finished the job. Single call, single model's price, right?*

A single call, but two billed parts. With the beta `fallbacks` parameter on the Claude API, a policy decline by Claude Fable 5.2 (`claude-fable-5-2`) makes the API re-run the request on your fallback model within the same call. When the decline comes mid-stream, it is billed at normal rates. The rescue then bills at the fallback model's own rates, which in your case are those of Claude Opus 4.8 (`claude-opus-4-8`). That rule describes mid-stream declines; don't apply it unchecked to a decline that comes before any output.